**Checklist: connecting a GitHub repository as a Claude plugin marketplace**

Owners on Claude Team and Enterprise plans can sync an organization plugin marketplace from a Git repository, provided Cowork and Skills are both enabled. Four checks are worth making before connecting one on GitHub.

**Is the repository's host and visibility supported?** github.com and GitHub Enterprise Server both work, as do gitlab.com and self-managed GitLab instances. A repository on github.com or gitlab.com has to be private or internal. Public repos aren't supported.

**Is the Claude GitHub App installed in that repository?** A repository that doesn't appear when you try to connect calls for this check. Two credentials are involved: your personal GitHub token is checked first to confirm access, and the sync itself runs on the GitHub App installation token.

**Do you have admin access to the repository?** This matters for "Sync automatically," the option that runs a sync whenever a pull request is merged into the default branch. Turning it on creates a webhook, which takes admin-level access through your personal GitHub connection. Without it, ask a repository admin to enable the toggle, or have your GitHub access upgraded.

**Has the app's Webhooks permission been approved?** On older installations, GitHub shows a "Claude is requesting updated permissions" prompt. A repository or organization admin needs to approve the Webhooks (Read & Write) permission on the installation.

Failing either of the last two checks produces the same symptom: manual updates work, but the toggle shows "Cannot access repository. Ensure the repository exists and the Claude GitHub App is installed."